**`/login` with Workforce Identity and Microsoft Entra ID in Claude Code**

`/login` in Claude Code gained two sign-in methods in version 2.1.345 (December 10, 2026): Workforce Identity for Vertex AI and Microsoft Entra ID for Foundry. They are for organizations managed in Anthropic's Enterprise Admin Console. This sign-in replaces gcloud or az.